A weekend agent for an event-ticketing platform has three messages open. A researcher describes a flaw he found in the checkout page, an organizer wants her money back for an unused month, and another customer asks when his card will next be charged. Two involve money, yet they may not belong together.

The routing rules of the ticket-triage skill in Anthropic's customer-support plugin separate them. Security handles data access concerns, vulnerability reports and compliance questions, so the researcher's report goes there. Billing/Finance handles refund requests, contract disputes and complex billing adjustments, which covers the organizer. Ordinary billing inquiries go to Tier 1, frontline support, and the question about the next charge is one of those. Running `/ticket-triage` on each message has Claude recommend a team with brief reasoning.